A blank field in a customer's request for quote is not grounds to halt intake. If the case that a plant cannot build the job rests only on information the customer left out, that case feeds into the scoring and the sequence continues. It is not treated as a hard disqualifier, the kind of finding that ends intake before any question goes to the customer. This is the position of `customer-inquiry-intake`, which instructs Claude on RFQ handling in Anthropic's Claude for Manufacturing plugin.